A catering company checks its Claude-generated prep lists with a waste score from 0 to 100, where a smaller number means less food thrown away. The latest prompt brought the score down, yet the eval report colours the drop as if things got worse.

Two optional fields on a hillclimb/v2 `Metric` (a graded criterion in `state.json`) were left at their defaults. `better` drives delta colouring and defaults to `"higher"`, so a metric where smaller is preferable needs `"lower"`. `scale` is the upper bound of the raw score range; it defaults to 1 for `binary` and 10 for `float` or `judge`, and any other bound, such as 5 or 100, must be set explicitly.

```json
{ "id": "waste", "label": "Waste", "kind": "float", "scale": 100, "better": "lower" }
```